Thirty to sixty seconds, or less, is the reading time to aim for when reporting a team's progress, plans and problems. The expected readers are executives, leadership and fellow teammates who know something about the team's work without knowing it in depth. Both the time target and the audience come from Anthropic's 3P updates guide, `3p-updates.md`, part of the internal-comms skill in the anthropics/skills repository.